A technical writer named her documentation server `team.docs` when she added it to Claude Code. The server offers a ready-made prompt called `summarize`, and she wants to type its command out directly, but she isn't sure what to do with the dot in the name.

Claude Code exposes prompts from Model Context Protocol (MCP) servers as commands, which can be typed as `/mcp__servername__promptname`. In that form, ASCII letters, digits, underscores, and hyphens in the server name stay as they are, and every other character must be replaced with `_`. The dot in `team.docs` therefore becomes an underscore:

```text
/mcp__team_docs__summarize
```

A name like `core-tools` needs no change, since hyphens are kept. She can also type `/` to see the available commands, where MCP prompts appear as `/servername:promptname (MCP)`.